The alias `claude-haiku-4-5` exists for convenience on the Claude API. When a request names it, the API resolves it to a pinned snapshot of Claude Haiku 4.5, as shown here:

```
Alias:            claude-haiku-4-5
Pinned snapshot:  claude-haiku-4-5-20251001
```

The dated string is also the model's Claude API model ID. Some other platforms use other strings, for example `claude-haiku-4-5@20251001` for Claude Models on Google Cloud (Google managed).